Catching syntax errors in Java as code is written, completing code with Javadoc documentation available on hover, and highlighting code semantically are three real-time features that Claude Code can gain for Java work. All three come from the Eclipse JDT Language Server, which is integrated with Claude Code by the Claude marketplace plugin named Java LSP (Eclipse JDT.LS), slug `jdtls-lsp`.